# A morning at the terminal with the Anthropic Terraform provider

Priya, an organization admin, is about to apply a configuration that creates a workspace on the Claude API. Since she runs Terraform by hand, she signs in with the `ant` command line and asks for organization-level scope:

```sh
ant auth login --profile admin --scope org:admin
terraform apply
```

A profile is a named, saved credential. Every `ant auth login` marks the profile it signs in to as the active one, and the Anthropic Terraform provider picks up the active profile without any environment variable. After the first command, `admin` is active.

Her shell startup file, however, still exports `ANTHROPIC_API_KEY` from an older project. That variable comes earlier in the provider's credential lookup order than a login does, so the provider uses the key. It prints no warning about the choice. `ANTHROPIC_AUTH_TOKEN` would have outranked the profile in the same silent way. The remedy is to clear the variable:

```sh
unset ANTHROPIC_API_KEY
terraform apply
```

Priya could also have named the profile in the configuration itself. A provider block with `profile = "admin"` always uses that profile and disregards every other credential in the environment, stray variables included. The silent override happens only when the block leaves `profile` unset.

Once the workspace exists, `admin` is still the active profile, and any configuration that relies on the active profile would run with it. She returns to her everyday login:

```sh
ant profile activate default
```